**A colleague told me the Brightflag plugin for Claude includes tools for listing things like departments and vendors. Is that true? I'm new to this and would like the exact names.**

Your colleague is right. Among the tools that Brightflag, an Enterprise Legal Management platform, lists for its plugin in the Claude marketplace are these listing tools:

- `list_departments`
- `list_entities`
- `list_geos`
- `list_users`
- `list_vendors`

A further tool with the same prefix, `list_matter_categories`, is named for categories of legal matters. Alongside the `list_` tools, the plugin provides one called `resolve_filter_name`, the only tool in its list whose name starts with `resolve_`.